`signature_delta` and `thinking_delta` are the event names to know for streaming thinking output from Claude through the Messages API. A streamed message can contain several kinds of content block, and `thinking` is one of them, next to `text` and `tool_use`. These two events stream the thinking output, whereas ordinary text comes as `text_delta`. If a stream is interrupted during a thinking block, that block cannot be partially recovered.